The `capacity-plan` skill in Anthropic's Operations plugin gives Claude extra instructions when certain tools are connected. With a project tracker, Claude is told to pull current workload and ticket assignments automatically and show upcoming sprint or quarter commitments per person. With a calendar, Claude is told to factor in PTO (paid time off), holidays and recurring meeting load, and to calculate actual available hours per person.